"Extract Representations" is the fourth and last step of the sysVI workflow in the scvi-tools skill of Anthropic's bio-research plugin. It saves the trained model's latent representation as `X_integrated`, computes neighbors from it with scanpy (`sc`), and runs UMAP and Leiden clustering. Integration is then checked on a UMAP colored by system, leiden cluster and cell type.

```python
adata.obsm["X_integrated"] = model.get_latent_representation()

sc.pp.neighbors(adata, use_rep="X_integrated")
sc.tl.umap(adata)
sc.tl.leiden(adata)

sc.pl.umap(adata, color=["system", "leiden", "cell_type"])
```